**Automatically rebuilding a prototype when the spec changes**

*Our spec changes constantly. Can Cowork rebuild the prototype without me asking each time?*

Yes, with a scheduled task. In Claude Cowork, type /schedule in the prompt or open Scheduled in the sidebar, then set your customized /design-handoff skill to rebuild from whatever is in the working folder. For example:

```
/schedule Weekdays at 7am, check Prototypes/Invite-Flow for changes and re-run /design-handoff, rebuilding prototype/index.html and bumping the version stamp.
```

Each weekday at 7am, that task checks the folder for spec or library changes, re-runs /design-handoff, and rebuilds the clickable HTML with a bumped version stamp.